The sole in-house lawyer at a craft brewery receives a letter from a distributor's counsel insisting on compensation for a cancelled order. He needs to know how strong the claim looks and what his choices are before deciding whether to reply.

In the litigation-legal plugin from Anthropic's GitHub repository anthropics/claude-for-legal, a demand letter received is handled with this command, where `[path]` points to the letter:

```
/litigation-legal:demand-received [path]
```

It outputs a `triage.md`, the analysis file that covers scope, merit, options and recommendation, and an optional response draft. The draft is optional because responding is a decision that follows triage. Both belong in the letter's folder under `inbound/`. The plugin treats every output as a draft for attorney review rather than a legal conclusion, so he reviews, verifies and decides.